A developer benchmarks five Claude models for a math tutoring app by swapping only the model name. She assumes that this makes the trial even, but the models start from different settings.

Effort is the parameter that steers adaptive thinking, in which the model decides how much to think. Its default on the Claude API is `high` for Claude Fable 5.2 and Claude Mythos 5.2 (the latter for verified organizations only). For Claude Opus 5.6, Claude Sonnet 5.6 and Claude Haiku 5.5 the default is `medium`. With nothing set, her trial compares two models at `high` against three at `medium`, so she should set effort explicitly or record the default beside each result.

Thinking modes differ too. Adaptive thinking is always on for Fable 5.2, Mythos 5.2, Opus 5.6 and Sonnet 5.6, while Haiku 5.5 is listed as adaptive without "always on".